**Representing a successful bash execution**

A non-error result of the `bash_code_execution` server tool has four parts in Claude's beta Messages API: the `stdout` string, the `stderr` string, the numeric `return_code`, and a `content` array of `bash_code_execution_output` entries identified by `file_id`. Together they form a `bash_code_execution_result`. That object becomes the required `content` of an outer block, which must also have a `tool_use_id` and may have `cache_control`. The outer block's type is `bash_code_execution_tool_result`.